**Q: I've got `output_format` in two styles: sometimes a dict, sometimes a model class given to a helper. Do both need renaming in `anthropic` 1.x?**

Only the dict style does. In the `anthropic` Python SDK 1.x, a raw dict passed as `output_format={...}` must move under the `format` key of `output_config`. That applies everywhere, helper methods included, so a dict given to a helper changes too.

The argument changes like this, with `...` standing for your existing contents:

```
0.x:  output_format={...}
1.x:  output_config={"format": {...}}
```

The helper form that passes a model class, `output_format=Model`, stays exactly as it is. A blind find-and-replace on `output_format` would therefore touch calls that are already correct, so check the value at each hit: dicts move and model classes stay.